A permission policy in Claude Managed Agents (beta) determines whether the model's call to a tool runs. In a self-hosted sandbox, the policy does not govern other code on the worker's host, the machine where your worker process runs. Such code can still reach a custom tool's code or credentials directly. `bash` commands that the agent runs count as code on that host, so the policy doesn't stop them either.